**I need to cut our Claude API bill but can't accept worse answers. What should I do first?**

Turn on prompt caching, which reuses repeated context across requests at lower cost. Anthropic groups Claude Platform's cost levers into two kinds. "Free wins" cut spend without touching quality, while "tradeoffs" such as model choice and effort give up some intelligence to save money. Prompt caching is the largest of the free wins, and Anthropic recommends it for any workload on any model.

As one measured example, a 20-issue triage job on Claude Sonnet 5 cost $3.36 USD a run with caching off and $0.57 USD with caching on. The other free wins are trimming unneeded tokens, auditing your prompt against the model you run, and batch processing at 50% off for work that can wait up to 24 hours.